**How long is my server's access token reused?**

*We issue one-hour tokens to Claude. Does it ask for a new one on every API call?*

No. In Claude Tag federated agent access, an access token from your authorization server is reused when its `expires_in` is between 5 minutes and 1 day. Reuse continues until about five minutes before the token expires, so a one-hour token serves requests for roughly 55 minutes. Tokens shorter than 10 minutes follow a different rule: they're reused until half their lifetime has passed, so an 8-minute token is reused for about 4 minutes. Tokens outside the 5-minute-to-1-day range, or with no `expires_in`, aren't reused. This is current behavior and may change.